# Briefing: Judging Severity When a Control Falls Short

**Context.** The audit-support skill in Anthropic's finance plugin offers a framework for classifying control problems found in SOX 404 testing of internal controls over financial reporting. It is not audit or legal advice, and it notes that auditors ultimately assess significance and materiality.

**First question: is there a deficiency?** The test is whether management or employees, doing their assigned jobs in the normal course, can prevent or detect misstatements on a timely basis. If the control's design or its operation does not allow that, a deficiency exists. The evaluator then weighs the likelihood that the failure leads to a misstatement, the potential magnitude, and the presence of a compensating control that mitigates the problem.

**Second question: does it merit the attention of those charged with governance?** A deficiency, or several in combination, is significant when it is important enough for that attention while remaining less severe than a material weakness. The skill's four indicators can be grouped by what they examine:
- *Size:* the misstatement that could result is more than inconsequential yet less than material.
- *Likelihood:* a material misstatement is more than remote but less than reasonably possible.
- *Mitigation:* a key control is deficient, and compensating controls do not fully mitigate it.
- *Accumulation:* deficiencies that are minor one by one amount to a significant concern together.

**Where the analysis is filed.** In the skill's suggested folder structure, each year has a Summary and Conclusions folder that holds the Deficiency Evaluation and the Management Assessment.

**Effect on later testing.** A deficiency identified in a prior period is one of the skill's five factors that increase the sample size for a control test.